The dpa-review skill in the privacy-legal plugin of Anthropic's claude-for-legal repository draws on two authorities during its term-by-term review of a Data Processing Agreement (DPA). Specific numeric and substantive positions, such as notice periods, breach timelines and acceptable/unacceptable floors, come from the team's configuration file:

```
~/.claude/plugins/config/claude-for-legal/privacy-legal/CLAUDE.md
```

They sit under the `## DPA playbook` heading. The regulatory floors that any DPA has to clear come from primary law instead. The skill tells Claude to research the currently operative rule for each applicable regime and to cite primary sources before stating a floor.